`apiKeyHelper`, the Claude Code setting whose command produces the credential for model requests, reruns when a request to the Anthropic API fails with `401` or `403`, whether the request went directly or through an LLM gateway. In v2.1.246 or later it also reruns before such a request is sent if the cached output is a JWT that expired after the helper produced it. Both reruns happen only when the helper's output is the credential Claude Code sends and `ANTHROPIC_AUTH_TOKEN` isn't set.